**One JWT file for everything in Linked billing, loaded at startup. Any problem?**

My identity provider issues both tokens, so I planned to point `ANTHROPIC_IDENTITY_TOKEN_FILE` and `CLIENT_ASSERTION_FILE` at the same file.

**Answer:** That plan has two problems. Linked billing (beta on the Claude API) involves two JWTs: the federation JWT, which SDK and CLI code uses to authenticate as your operator service account, and the client assertion, which requests to `auth.claude.com` need. They usually need different audiences, so give each its own file.

Loading once is the second problem. The JWT in the file named by `CLIENT_ASSERTION_FILE` rotates. Anthropic's samples that use this variable read the file anew for every request for that reason, and your code should do the same.